**Walkthrough: the Claude-based tools behind a customer account at Anthropic**

Anthropic's Enterprise AI Transformation Guide describes several tools that support its sales work. The steps below arrange them around a single customer account; every result is as Anthropic reports it.

1. **The customer creates a new Anthropic organization.** A Slack notification informs the sales team in real time. Anthropic says Claude Code enabled the rapid development of these notification systems.

2. **An account alert is generated.** An engineer in Revenue Operations (RevOps) used Claude Code to create automated email systems that pull first-party usage data from Databricks and produce personalized account alerts with charts and insights.

3. **A custom Salesforce application supports the work.** The same RevOps engineer built an entire Salesforce application in under a week. It included an org chart solution that would typically cost hundreds of thousands annually. Anthropic presents this as an example of RevOps turning work that typically takes months into days.

4. **The account executive prepares a briefing.** Account executives use Claude for Work daily and keep a project-based knowledge base containing all meeting notes, preparation documents and relevant research on the customer. An executive briefing document that previously took six hours now takes one hour with Claude's assistance.

5. **A contract question comes up.** Instead of routing it straight to legal, the employee uses Claude as a preliminary legal assistant to review terms of service, understand contract changes or draft a compliance response for internal review. Anthropic says this practice significantly lowers ticket volume to legal departments, leaving legal teams to focus on complex negotiations.